A Project Artifact status page can be updated after it is first published as a claude.ai artifact. The user says "refresh the artifact", and the plugin redeploys the page to the same URL it had before. Along with the redeployment, the plugin gives a delta summary, meaning an account of what changed.